**I added an `if` condition to my `Stop` hook in Claude Code and now the hook never fires. What did I break?**

`Stop` doesn't support that field. The `if` field filters a hook handler by tool name and arguments, and it works on six events only:

- `PreToolUse`
- `PostToolUse`
- `PostToolUseFailure`
- `PermissionRequest`
- `PermissionDenied`
- `PreSkillShellCommand`

On any other event, Claude Code doesn't ignore the field and carry on. The hook doesn't run. The same thing would happen if you put `if` on a `SessionStart`, `Notification` or `UserPromptSubmit` handler. Take `if` off the `Stop` handler to get the hook running again.